`read:project_tags` is the scope that the List Project Tag Values endpoint of the Claude Admin API requires on its credential. The accepted credential is an organization-level Admin API key that carries this scope. With such a key, a caller can send `GET /v1/organizations/apps/project_tag_keys/{project_tag_key_id}/values` and read the values on a tag key's list. The endpoint is part of the Admin API for project tags, in beta for eligible Claude Enterprise organizations.